The Medidata connector, which links Claude to Medidata's clinical trial platform data, can also be used in Claude Code. Setup begins in Claude, where the user connects Medidata first. Next, the user signs in to Claude Code with the same Claude account and restarts Claude Code. If a different account is signed in, this command switches accounts:

```
/login
```